Rolling productions and common-interest productions are especially apt to hold privileged or unreviewed material, and eDiscovery productions in general often do. In-house matter files, for their part, are often privileged by default. The protections at issue include attorney-client, work product, common interest and joint defense. This is how Anthropic's `/chronology` skill, from the litigation-legal plugin in the claude-for-legal GitHub repository, describes the documents that timeline work pulls from when it introduces its privilege gate.